## Zoom Rivet: One Client, Three Jobs

The partner-built Zoom plugin in Anthropic's `anthropics/knowledge-work-plugins` repository is a Claude plugin for planning, building and debugging Zoom integrations. Its rivet-sdk skill describes Zoom Rivet as wrapping three concerns into a single module client. The first is auth and token orchestration. The second is a webhook receiver with event dispatch, which accepts incoming event notifications and passes them to the app's handlers. The third is a set of typed wrappers for REST API endpoints.

In the skill's architecture model, the developer's Rivet app is written for Node.js/TypeScript and sits opposite the app configuration in the Zoom Marketplace. Two flows connect them: OAuth install with token exchange, and webhooks, which reach the app as `POST /zoom/events`. Inside the app are the Rivet module clients, each exposing a `webEventConsumer` for events and `endpoints.*` REST wrappers that call the Zoom APIs.

Six module clients or client families are listed:

- `ChatbotClient`
- `TeamChatClient`
- `Meetings*Client`
- `Users*Client`
- `Phone*Client`
- `VideoSdkClient`

An asterisk stands in for part of a client name, so `UsersS2SAuthClient` matches the pattern `Users*Client`.

Choosing among these clients is the first of eight lifecycle steps that the skill sets out. After selecting modules, the developer picks the auth model by module, configures client options, registers listeners and starts servers. The last three steps are wiring Marketplace subscriptions, processing API calls and events, and operating and upgrading the app.